**`filter[]` on List User Activity**

`filter[]` scopes the results of the Claude API's List User Activity endpoint (Claude Enterprise plan, `read:analytics` key) to specific members, groups or a chat project. Each entry has the form `dimension:value`, and a request can hold at most 100 entries. Repeating the parameter within one dimension means OR, while entries across different dimensions combine with AND. The supported dimensions are `project_id`, `rbac_group_id` and `user_id`. Any unsupported dimension returns 400. A `project_id` entry cannot be paired with an `rbac_group_id` entry.

```http
GET /v1/organizations/analytics/users?filter[]=rbac_group_id:{id}
```